"three of six cases have active deadlines in first 14 days; consider front-loading ramp exercises on those practice areas" is the sample cross-handoff pattern given in a template from the legal-clinic plugin in Anthropic's claude-for-legal repository. Alongside such patterns, the professor is told about cases that need closer supervision because of concern over student performance, and about outgoing students willing to stay on consult, for example a graduating 3L who wants to mentor the 2L taking over. These items make up "Notes for professor" in the `/semester-handoff` cohort summary.